**Code review checklist for the Long-Horizon Coding Agent Demo**

The repository `anthropics/riv2025-long-horizon-coding-agent-demo` was built for AWS re:Invent 2025 and is archived, so issues and pull requests are no longer reviewed. Anyone adapting it can check changes against the conventions in its ONBOARDING.md guide. In that guide, the *harness* is the system that runs the agent, and Canopy is the app the agent generates.

1. **Does every generated AWS resource start with `canopy-`?** Names such as `canopy-projects-table` and `canopy-create-project` are correct. This rule is functional: the IAM policies are scoped to `canopy-*`, so a resource without the prefix gets permission errors at runtime.
2. **Is the CDK stack named `canopy-app-stack`?** That is the name the guide specifies.
3. **Does the Python follow the casing rules?** Functions and variables use snake_case, as in `track_screenshot_read()`. Classes use PascalCase, as in `LoggingManager`.
4. **Does the TypeScript or React code follow its own rules?** Components use PascalCase and functions use camelCase.
5. **Is the work on the right Git branch?** `agent-runtime` holds the generated app, `issue-N` branches are the per-issue alternative, and the guide lists `kb/improved-harness` as the active harness branch.
6. **Does a `print()` call assume timestamps and a log file?** Those come from `LoggingManager` in `src/logging_utils.py`, which wraps `print()` in `claude_code.py`. It covers the agent session loop only, so code in `bedrock_entrypoint.py` does not receive that treatment.